# Questions and Answers: Bank Lines, Billing and Statements in the Arfiti Plugin

The Arfiti plugin brings the Arfiti finance system into Claude. These answers cover two of its skills and two of its slash commands. The skills act through MCP (Model Context Protocol) tools.

**How are unreconciled bank statement lines handled?**
They are the job of `arfiti-bank-statement-lines`. Its scope is a single bank account, or a single card programme. Settling a line can mean confirming a payment-batch line, or it can mean using `submit` to post a bank entry or a payment.

**Why was a contract left unbilled?**
The `arfiti-billing` skill reads that outcome. It runs the governed billing operation for one legal entity and looks at which contracts were billed, which were skipped and which were held, together with why. Obtaining missing usage is also part of its job.

**Which command shows how cash moved from opening to closing?**
That is `/cash-flow`. It presents the server's cash flow statement with an opening-to-closing cash bridge and a reconciliation verdict.

**Does `/cash-flow` reformat the figures?**
No. It has no formatter, so the rows and totals are displayed as the server returns them.

**What comes with the balance sheet?**
The `/balance-sheet` command presents the server's balance sheet and its reconciliation verdict. An earnings bridge and labelled liquidity ratios are included, and a comparison is optional. Unlike `/cash-flow`, it does rely on a formatter, which is `format_balance_sheet.py`.